**My style prompt took months to tune on an earlier model, so I figured long-form articles would sound identical after swapping in Claude Opus 4.8. Safe assumption?**

Not safe. Prose style in long-form writing can shift with any new model, and Claude Opus 4.8 has its own baseline. It leans toward a direct, opinionated voice. It uses minimal validation-forward phrasing, meaning it spends few words affirming the reader first, and it uses emoji sparingly.

For a product that depends on a specific voice, re-evaluate the style prompts against that baseline. Generate some articles on Claude Opus 4.8, compare them with your intended voice, and adjust. If you need something warmer or more conversational, add a line such as "Use a warm, collaborative tone. Acknowledge the user's framing before answering."